**Console or Admin API: two ways to put a CMEK key to work on Claude Platform**

A platform engineer with a new AWS KMS key has to decide how to bring it into Claude Platform as a customer-managed encryption key (CMEK). The job has two stages. The key is first added for the organization, where it joins the **Encryption keys** list in the Claude Console. It is then attached to a workspace, which in the Console is picked on the Data retention page.

**By hand in the Claude Console.** Registration runs in this order: **Add key**, a **Display name**, **AWS KMS**, **Continue**, the key ARN, **Add**. The key then shows in the list, where **Verify** beside it tests the connection. Attachment follows as its own step.

One kind of organization sees more in this flow. With legacy zero data retention (Legacy ZDR), the **Encryption key** field appears only after you pick the workspace and select **Standard data retention**. Clicking **Save** is then followed by clicking **Accept** on the data retention terms.

**By script with the Admin API.** When the engineer wants the add-and-attach work automated, the Admin API is the alternative to clicking through the Console on Claude Platform.

**What the choice doesn't change.** Attachment is permanent under either method. The workspace's key can't be removed or exchanged for a different one, and if the key is deleted, Anthropic can't recover the data under it. The workspace must be one that retains data, and a new workspace is the better target because existing data stays under Anthropic's key.